Suppose a high-school US History request is answered with elementary codes. That means the search terms missed, one attempt is used up, and Claude should retry with other keywords: the course name, the era, the standard family. Only once three searches have failed to give a usable standard does Claude turn to training knowledge for the closest standard for that grade and topic, marking the lesson plan with the partial-coverage footer. This cap of 3 `find_standard_statement` calls to the Learning Commons Knowledge Graph is set by the `k12-lesson-plan-creation` skill in anthropics/k12-teacher-skills.